**"Using ANTHROPIC_API_KEY." in PHP logs and Ruby standard error**

`Anthropic: ANTHROPIC_API_KEY and ANTHROPIC_AUTH_TOKEN are both set. Using ANTHROPIC_API_KEY.` is a warning from the Anthropic PHP and Ruby SDK releases for Claude API version `2026-10-21`. It appears when the client gets no credential argument and both variables are set. The key is sent; `client.auth_token` is `nil` in Ruby and the `authToken` property is empty in PHP. Ruby prints it once per process to standard error through `Kernel#warn`. PHP's `error_log()` writes it once per process, meaning once per request on a web server. Unset the variable you don't use.